After hearing that newer Grafana versions label the familiar routes as outdated, an operations lead wonders whether his team's scripts are about to break.

The endpoint reference in the grafana-api skill, part of Anthropic's claude-tag-plugins repository, addresses this. It says Grafana's API has grown organically, so paths aren't consistently versioned, and most of them live under `/api/`. Starting with Grafana 13, those `/api/` routes are flagged as legacy in favor of Kubernetes-style resource APIs under `/apis/<group>.grafana.app/...`.

According to the reference, the legacy routes are not being disabled and remain fully operative, and the endpoints it lists work on current Grafana Cloud and self-hosted instances. His scripts can keep calling routes such as `GET /api/search`. Grafana's official documentation catalogues the legacy routes under `.../http-api/api-legacy/`, where he can look them up.